A school office receives hundreds of automated notices, and Omar, its IT volunteer, is scripting a cleanup in Zoom Mail. It should discard messages, restore any discarded by mistake, and remove or change many at once. He assumes anything that removes mail falls under a `delete` permission.

The granular scopes reference in the Zoom plugin for Claude, from Anthropic's knowledge-work-plugins repository, shows otherwise. It maps endpoints to granular OAuth scopes, their permission strings, and all four trash and batch endpoints use `write` scopes. Moving an email to the TRASH folder uses `email:write:trash_msg`, and moving it out of TRASH uses `email:write:untrash_msg`. Batch delete uses `email:write:batch_delete_msgs`, and batch modify uses `email:write:batch_modify_msgs`. Each is also listed with an `:admin` variant. Deleting a single existing email, by contrast, is listed as `email:delete:msg`.